**Security review wants to know what the Enterprise Frontier Safeguards Terraform actually creates in our AWS account. What's the inventory?**

The Terraform setup for an Enterprise Frontier Safeguards (EFS) customer-held bucket on Claude Platform, `customer-bucket-setup.tf`, creates three kinds of things:

- one Amazon S3 bucket that holds retained data, transcripts and review files
- one KMS key that encrypts that bucket
- seven IAM roles through which Anthropic reaches the bucket

Your reviewers can read each role's full policy in the copy Anthropic publishes in its documentation, but that copy is for reading only. It has the placeholder `o-xxxxxxxxxx` where Anthropic's AWS organization ID belongs, so don't deploy it. When you're ready to apply, use the file that the Claude Console gives you.